Opus 4.5 was added to Claude Code in version 2.0.51, released on November 24, 2025. That release also introduced Claude Code for Desktop, available at https://claude.com/download, and let Pro users purchase extra usage in order to use Opus 4.5 in Claude Code. The terms for Pro users changed with Claude Code 2.0.58 on December 3, 2025, which gave them access to Opus 4.5 as part of their subscription.